A valuation that needs cash flow projections in Excel, toggles for different scenarios, and tables showing how key assumptions move the result is a job Claude can structure for a finance professional. It also calculates the weighted average cost of capital (WACC) and writes an executive summary giving a valuation range and its main drivers. Broker research, FactSet consensus estimates, and public fundamentals from FactSet, CapIQ, or Daloopa are the recommended inputs. The tool is the Discounted Cash Flow (DCF) modeling Skill, a research preview for Claude for Financial Services users who join the waitlist.